`betas` is the argument of `client.beta.messages.create` in the Anthropic Python SDK that lists the betas for a request. On an `AnthropicBedrock` client, which calls Amazon Bedrock's `bedrock-runtime` endpoint, the SDK puts this value in the request body, where the InvokeModel API reads it. The beta's own parameter is passed alongside.

```python
from anthropic import AnthropicBedrock

client = AnthropicBedrock(aws_region="us-west-2")

response = client.beta.messages.create(
    model="global.anthropic.claude-opus-4-6-v1",
    max_tokens=16000,
    betas=["compact-2026-09-04"],
    messages=[
        {"role": "user", "content": "Name the main entities for a recipe app."},
        {"role": "assistant", "content": "Recipe, Ingredient, and Step."},
        {"role": "user", "content": "Now suggest field names for Recipe."},
    ],
    compaction={"type": "summarize"},
)
```

For another beta, swap both the name and `compaction`. Install the SDK with `pip install -U "anthropic[bedrock]<2"`.